# Questions from organization Owners about Claude Code seats and limits

**A member on our older Enterprise plan needs Claude Code. Where do I change the seat?**
Go to Organization settings > Organization. From there, an Owner can buy a seat that includes Claude Code or reassign one that the organization already has. The qualifying types on older Enterprise plans are Chat + Claude Code seats and Premium seats.

**Will members on a usage-based Enterprise plan hit a cap on their seat?**
No. Per-seat usage limits do not exist on usage-based Enterprise plans, a group that includes self-serve Enterprise. The organization's usage is based on consumption, and it is billed at API rates.

**Our plan has included usage limits. Can people keep working after they reach them?**
Yes, if the organization turns on extra usage. This option is available on Team plans and on seat-based Enterprise plans. With it enabled, members can continue in both Claude and Claude Code once their included usage is spent.

**One developer on our Team plan has a much heavier workload than the rest. Does that person need a special seat to get Claude Code?**
Access needs no special seat, because all Team plan seats come with Claude Code. A Premium seat is worth considering for the workload itself, since Premium seats offer more usage. Extra usage addresses a different moment, the point at which a member has already reached the included limit.